**Who sets the monthly limit on Claude Tag spending?**

> Finance asked what our Claude Tag monthly limit is. Nobody remembers choosing one, so I told them it's whatever the default is.

That answer needs correcting. Claude Tag, meaning Claude in Slack, has no monthly spend limit of its own until a person saves one in claude.ai. If nobody has done so, Claude Tag has no limit of its own in effect.

For this reason, check the Claude Tag spend limit before turning Claude on in a newly connected Slack workspace, including when you do it with Anthropic's Terraform provider. The provider uses the Claude Tag API, which is in beta and available to Claude Enterprise organizations only.